Drafting an announcement for staff at a ferry operator, the IT developer writes "all our past and future Claude data is now under our own key." He also needs to know which on-screen message tells him the email can go out.

On Claude Enterprise, clicking **Add** for a customer-managed encryption key (CMEK) from Azure Key Vault starts a check that can last up to 30 seconds. **Encryption key configured.** means it worked, and he clicks **Done**. **The encryption key couldn't be added.** means he should find the cause and retry. The draft sentence needs a correction, because the key protects data written from the time it was added onward. The email is also a good place to tell users which features changed.